Technical writer Siobhán keeps her team's handbook in Git and wants her local copy linked to a second remote. She asks Claude Code to add it, and the command returns:

```
could not lock config file .git/config
```

Claude Code's Bash sandboxing, which she has turned on, runs Claude's shell commands in a sandbox, and a sandboxed command can fail when it writes to a protected path. The file `.git/config` is one of those protected paths. Git commands such as `git config` and `git remote add` write to that file, so they run into this error.

The fix is to run these Git commands in a terminal outside Claude Code. Siobhán opens her regular terminal and runs `git remote add` there herself.